The `documents` list in the reranking code of the Claude Cookbook's contextual retrieval guide (September 13, 2024) holds the strings that Cohere's `rerank-english-v3.0` model scores. Every string joins two metadata fields of a retrieved chunk: `original_content`, the chunk's own text, and `contextualized_content`, the context generated for that chunk. A blank line and the label `Context: ` separate them. The Python list comprehension runs over `semantic_results`, the candidates returned by the contextual vector database.

```python
documents = [
    f"{res['metadata']['original_content']}\n\nContext: {res['metadata']['contextualized_content']}"
    for res in semantic_results
]
```